**I swapped `anthropic-java` out for one of the add-on artifacts, figuring it was a superset. Now `AnthropicOkHttpClient` can't be resolved. What did I break?**

You removed the core library. In the Anthropic Java SDK, add-ons supplement `anthropic-java` rather than replace it, and `anthropic-java` is the artifact that provides `AnthropicOkHttpClient`. Cloud platform integrations and the client-side MCP helpers are each shipped as their own add-on artifact, and every one of them has to be installed next to the core.

Put `anthropic-java` back and pin both to one version. With the MCP helpers as the add-on:

```kotlin
implementation("com.anthropic:anthropic-java:3.27.0")
implementation("com.anthropic:anthropic-java-mcp:3.27.0")
```

For a cloud platform integration, substitute that platform's artifact name on the second line. When you upgrade, change both version numbers together.